**Debug lines that never arrive in pino**

A developer on a language-tutoring app wants to see why some Claude calls behave oddly. She has connected pino to the Anthropic TypeScript SDK and asked the SDK for its most detailed output, yet no debug lines appear.

Two filters sit between the SDK and her terminal. The first is the `logLevel` client option, which decides what the SDK hands to a custom logger; its default is `'warn'`. The second is the logger's own level, which can discard part of what it receives. Pino starts at `"info"`, and that level hides debug messages. She opened only the first filter, so pino must be set to debug as well:

```typescript
import pino from "pino";

const logger = pino({ level: "debug" });

const client = new Anthropic({
  logger: logger.child({ name: "Anthropic" }),
  logLevel: "debug"
});
```

Raising pino's level alone would not have worked either, because `logLevel` keeps applying when a custom logger is in use.